Rosa runs scheduling for a catering company. Her event dates, menus and staff assignments sit in Airtable tables, and whenever she works through a plan with Claude she ends up retyping pieces of those tables into the chat so the conversation has something real to work from.

The Airtable connector addresses this gap. It is listed in the Claude marketplace on claude.com under the name Airtable, with the tagline "Bring your structured data to Claude". Its purpose, as the listing states it, is to bring operational data and context into the flow of Claude conversations. Rosa's schedules are that kind of operational data, so the connector puts them within reach of the chat. To get it, she opens the Airtable listing in the Claude marketplace and selects "Add to Claude", which opens in a new tab.